A regional news site generates its morning forecast article from a Java job, and on busy days the text stops mid-sentence because the output limit was reached.

With the Java SDK's beta tool runner, the helper that loops over requests and tool calls, the job can retry that turn with more room. It checks for `BetaStopReason.MAX_TOKENS`, breaks once the limit reaches a ceiling of its own choosing (8192 here), and otherwise doubles the limit. `setNextParams()` prevents the truncated message from being appended, so the same conversation prefix is resent with the larger budget.

```java
long ceiling = 8192;

for (BetaMessage message : runner) {
    if (BetaStopReason.MAX_TOKENS.equals(message.stopReason().orElse(null))) {
        long current = runner.params().maxTokens();
        if (current >= ceiling) {
            break;
        }
        long doubled = Math.min(current * 2, ceiling);
        runner.setNextParams(runner.params().toBuilder()
            .maxTokens(doubled)
            .build());
    }
}
```

Mutating only on the `max_tokens` branch keeps the loop converging. Normal turns are auto-appended, and the runner exits when no more tool calls remain.